**Q: We run Claude on Google Cloud under the Google managed option, and a sister team uses Microsoft Foundry hosted on Anthropic. Can both teams get automatic summarization of old context in long chats?**

Both can. The feature is threshold compaction: you set a token threshold on ordinary requests, and the API summarizes older context partway through a request once input tokens reach it. It is in beta through the Messages API on Claude Models on Google Cloud (Google managed) and on Microsoft Foundry (hosted on Anthropic). The supported model list is identical on those two platforms, so a model that supports threshold compaction for your team, such as Claude Opus 5.6 or Claude Sonnet 5.6, supports it for the other team as well.